Priya maintains internal tooling and is about to write her first slash commands for a Claude Code plugin. Before starting, she wants a short list of the building blocks that such commands usually rely on.

That list exists in `examples/plugin-commands.md`, part of the command-development skill in the plugin-dev plugin of the anthropics/claude-plugins-official repository. The file summarizes seven common patterns. Plugin script execution runs a script shipped with the plugin. Plugin configuration loading pulls in a config file, and plugin template usage pulls in a template for generation. Agent invocation hands complex tasks to a plugin agent, while skill reference draws on a plugin skill for specialized knowledge. Input validation checks the arguments a command receives, and resource validation confirms that required plugin files exist. Priya can sort each step of her planned command into one of those seven patterns and copy the matching snippet.